**Failing loudly or discarding invalid thinking**

A developer who wants any changed history rejected outright can have the Claude API return a 400 error whenever a thinking block fails the prefix check, the test that nothing before the block has changed. One who prefers that the invalid blocks be discarded can ask for that instead. Both outcomes come from one beta setting, `thinking.block_binding.prefix_mismatch_behavior`: `"error"` for rejection, `"drop_block"` for removal. Send the `thinking-binding-controls-2026-08-01` beta header with it. Only the relevant field is shown here:

```json
{"thinking": {"block_binding": {"prefix_mismatch_behavior": "drop_block"}}}
```